**How to create a workspace from a terminal with the Anthropic Terraform provider**

These steps use the getting-started configuration from the README of the Anthropic Terraform provider to create one workspace named `research`.

**1. Write the configuration.**

```hcl
terraform {
  required_providers {
    anthropic = {
      source  = "anthropics/anthropic"
      version = "~> 0.5.1"
    }
  }
}

provider "anthropic" {
  organization_id = "00000000-0000-0000-0000-000000000000" # From Organization settings in the Claude Console
}

resource "anthropic_workspace" "research" {
  name = "research"
}
```

The `required_providers` block declares the provider at `anthropics/anthropic` with the version constraint `~> 0.5.1`. The `anthropic_workspace` resource defines the workspace, and its `name` argument names it.

**2. Fill in the organization ID.** The zeros stand in for your own value. Open Organization settings in the Claude Console, find the ID there, and set it as `organization_id` in the `provider "anthropic"` block.

**3. Log in.** At a terminal, the credential comes from the `ant` CLI. Log in to a profile called `admin` with the `org:admin` scope, then select that profile through an environment variable:

```sh
ant auth login --profile admin --scope org:admin
export ANTHROPIC_PROFILE=admin
```

**4. Clear competing variables.** Unset `ANTHROPIC_API_KEY` and `ANTHROPIC_AUTH_TOKEN`. The provider uses these two variables first, so either one left in the shell takes precedence over the profile.

**5. Apply.** With the credential in place, run the two Terraform commands in order:

```sh
terraform init
terraform apply
```